**Question, short version:** Claude Tag API, new Bundle credential. Method, URL, body? And if one field is bad, do I have cleanup to do?

**Answer:** Use `POST https://api.anthropic.com/v1/organizations/claude_tag/bundles/{bundle_id}/credentials`. Three body fields are required: `display_name`, `allowed_hosts` and `auth`. A fourth, `path_prefixes`, is optional. A successful call responds with the credential it just added.

```json
{
  "display_name": "Ticketing service",
  "allowed_hosts": ["tickets.example.com"],
  "auth": {
    "type": "bearer",
    "headers": [{"name": "Authorization", "value": "Bearer YOUR_TOKEN"}]
  }
}
```

No cleanup is needed after a rejection. One refused field means the API saves none of the request, so correct that field and send the whole body again. The Claude Tag API is in beta and open only to Claude Enterprise organizations; send an Enterprise Admin API key plus the Claude Tag API headers.